An infrastructure engineer's tool boots a virtual machine, does substantial setup, and then waits for the user to say what to do on it. A colleague suggests simply rerunning everything once the user replies, but the machine is already running and the setup would be lost.

Model Context Protocol (MCP) proposal SEP-2322, "Multi Round-Trip Requests" (created 2026-02-03, status Final), calls this a persistent tool: one that accumulates state on the server side. Such a server may generate a large amount of state before requesting more information and need to pick it up afterward. It may also keep processing in the background while waiting, which requires server-side state to track that work. Accessing an agent and spinning up a VM that needs user interaction are the proposal's examples. Starting from scratch describes the other type, ephemeral tools, so her design must retain its state.